**Printing an async hook's response**

An async hook's JSON response in Claude Code goes to stdout. Async hooks are command hooks set to `"async": true`. Print the response alone, or, if the hook also prints other text, put it on one line of its own. A response that spans several lines requires Claude Code v2.1.295 or later.

```bash
jq -nc --arg msg "$MSG" '{hookSpecificOutput: {hookEventName: "PostToolUse", additionalContext: $msg}}'
```